# Questions from a team adopting Claude Code

**We want Claude to query our database. Do we write a skill for that?**
Access comes from MCP, the protocol that connects Claude to external services. An MCP server exposes tools and data for one system and takes care of the connection and authentication. Database queries, Slack integration, and browser control are all MCP territory. A skill is a different thing: knowledge, workflows, or reference material, such as a code review checklist, a deploy workflow, or an API style guide.

**Once MCP is connected, is a skill redundant?**
No, the two solve different problems and work well as a pair. The server hands Claude the tools, and the skill explains how to use them well. A skill holding your schema and query patterns complements a database server, and a `/post-to-slack` workflow holding your message formatting rules complements a Slack server.

**I run two sessions, and one found something the other needs. How do I get it across?**
Tell Claude in the first session to send the finding. It arrives by cross-session messaging, the Claude Code feature that delivers a message from one of your sessions to another. A typical case is one session warning the other that a change it made breaks what the other is building on.

**Can we change the tone and format of Claude's replies without writing anything ourselves?**
Yes, if one of the supplied styles fits. An output style sets Claude's role, tone, and response format, and Claude Code includes built-in ones. You can also write a custom output style when your team needs something the built-in styles do not cover.